With a user profile, an end customer's Claude API traffic becomes distinguishable to Anthropic in two directions: from the organization's own usage, and from the traffic of the organization's other end customers. End customers are those who use Claude through the organization's product or platform. Once traffic is separated this way, a restriction or a ban can apply to one user profile instead of the whole organization.